A graduate student has a folder of recorded conversations turned into text and no plan for shaping them into chapters. The workflow that Audience Strategies uses for its "State of Electronic Music" report, described in Anthropic's case study, shows one sequence. The team takes transcripts from otter.ai and uploads them to dedicated Claude projects, which are shareable and hold knowledge files. A series of prompts then has Claude do four jobs. It generates high-level summaries of key takeaways. It categorizes insights according to the report's sections: economic impact, cultural significance and policy challenges. It extracts quotes that capture unique perspectives. It also identifies emergent themes that run across multiple interviews. The team checks and edits every piece of AI-generated content afterward.